**Q: I'm evaluating Cowork for our Team plan. When it runs code, where does that execution actually happen? And is it the same on Enterprise?**

That depends on the kind of session. On both Team and Enterprise plans, a Claude Cowork session can run in one of two places: in the cloud or locally. A cloud session runs its tasks on Anthropic's infrastructure. A local session keeps Claude's work on the user's own computer, and the code runs inside an isolated virtual machine on that computer. So for a member working in a local session, the answer is "on their machine, within an isolated VM."